Requests from a subtitle-translation tool began returning 400 the day it moved to Claude Mythos 5.2. The tool tidies timecodes in earlier messages, replays Claude's reasoning with them, and never configured what should happen after such an edit.

That setting is `prefix_mismatch_behavior`, part of preserved thinking on the Claude API. It governs a failed prefix check, the test that the conversation before a replayed `thinking` block is unchanged. On Claude Mythos 5.2 and Claude Fable 5.2, leaving it unset turns a failure into a 400 on every account. These two models have no record-only mode, in which a failure is merely listed as a `thinking_mismatch_allowed` entry.

For a request whose replayed blocks fail the check, `"drop_block"` is the only value that avoids the 400; the failing blocks are dropped as `prefix_binding_mismatch`. Ending the timecode edits removes the failure itself.